A high share of duplicates is normal when an ATAC-seq sample had low input, and duplicates are removed by default. When too few peaks are called, there are two options: `--macs_qvalue 0.1` lowers the threshold, and `--narrow_peak false` produces broader peaks. A low fraction of reads in peaks (FRiP) may point to over-transposition, and the step to take is reviewing library complexity in `plotFingerprint/`. This guidance is the bio-research plugin's troubleshooting advice for nf-core/atacseq 2.1.2, found in anthropics/knowledge-work-plugins.